During a `/ship` or `/steward` watch on GitLab, Bitbucket, or Azure DevOps, Claude Code can leave comments and resolve threads, and those actions are taken under your name. Re-running a failed check is also possible, for GitLab and Azure DevOps checks. The tool responsible is `CodeHost`. A limited watch doesn't include it, and Claude Code versions earlier than v2.1.348 don't meet its requirement.